Claude for Manufacturing's daily-production-report skill gives Claude five steps for a busy floor drawing when setting up the floor view, its schematic of the plant. Claude is to state the machine count first, give one table per area, take approval one zone at a time past about 12 machines, keep one floor per layout, and choose density by the skill's *Dense floors* rules, which set how much each machine shows by the number of confirmed machines drawn. The count leads so that a machine missed on the drawing gets noticed.